Creating a vtfy.link short URL, updating a Playground demo or making a new Vuetify Bin from an AI agent goes through Vuetify One OAuth, with no API key to paste in. Reading the public documentation needs no account at all. This split between open documentation tools and OAuth for create and update actions is how access works in Vuetify MCP, the official hosted Model Context Protocol server for Vuetify.